Before a difficult call with a vendor, a supplier quality manager wants to be sure the case he is handed shows the facts that point away from the vendor as well as those that point toward it.

The evidence block of the supplier-caused flag contract, part of Anthropic's claude-for-manufacturing plugin, is built for that. It requires `evidence_for`, a list in which each item cites its source, and `evidence_against`, a list that may be empty but must be present. The contract's reasoning is that passing only supporting evidence is how a supplier gets accused on half the picture. The boolean `escape_occurred` is also required and records whether nonconforming parts reached a customer. `lot_clustering_observed`, a boolean or null saying whether failures clustered by material lot, is marked "Degrades" instead of required.